One prerequisite comes ahead of every step when you plan to replace a Claude Enterprise MCP tunnel's install with one that uses another certificate option. Look for unfinished work on the tunnel's certificate authority (CA). If you started swapping one CA for another and haven't completed it, don't choose a new install name or set up the second install yet. The task to finish before starting is the CA replacement.